**Keeping matters separate during a DPA review**

Files from one matter are off limits while working on another, unless the `Cross-matter context` setting is `on`. With matter workspaces enabled, context and overrides come from the active matter's own `matter.md`, and finished outputs are saved under `~/.claude/plugins/config/claude-for-legal/privacy-legal/matters/<matter-slug>/`. Claude gets these rules from `dpa-review`, the Data Processing Agreement review skill in the privacy-legal plugin of Anthropic's anthropics/claude-for-legal repository.